A board member at an insurance firm, reading about AI that writes code, asks who has the final say when a large company adopts it. For T-Mobile, Anthropic's December 17, 2026 article said that human expertise remains central as AI becomes more deeply integrated into engineering processes. T-Mobile's engineers review and validate AI-generated code, assess proposed fixes, and make the decisions about what moves into production. MIRA, the company's Claude-powered system for investigating customer issues, shows the pattern: its agents send a proposed fix to the developer who owns the code, and an engineer approves it before it ships. The article also gave the order of adoption. T-Mobile completed security and governance reviews before it expanded Claude's use across its software engineering teams.